Type of Change is a section of the pull request template in the anthropics/claude-quickstarts GitHub repository, and it classifies a contribution with five checkboxes. Four of them are fixed categories: bug fix, new feature, documentation update and code refactoring. The fifth, Other, asks the contributor to describe the change.

```markdown
## Type of Change
- [ ] Bug fix
- [ ] New feature
- [ ] Documentation update
- [ ] Code refactoring
- [ ] Other (please describe):
```